Before reviewing and merging a layout fix on September 15, Firecrawl cofounder Eric Ciarla knew which part had not been verified. A login stood in front of the live page, and the report accompanying the work said the layout check had been done on an isolated copy instead. That disclosure came from Claude, working in Slack through Claude Tag, Anthropic's agent for team channels, as Anthropic's Firecrawl case study recounts.